Smartwatch screens are tiny, and a running-coach app's Claude API messages overflow them. The same requests also spend more on reasoning than the developer expected for a pace tip. His one fix for both problems, a lower length cap, leaves sentences unfinished.

These are two kinds of output with two separate controls. The visible response gets shorter when the prompt specifies the exact output shape, ideally with an example:

```text
Reply with one sentence of at most 12 words.
Example: Ease off slightly; you are ahead of target pace.
```

Reasoning gets shorter through the effort parameter, `output_config.effort`, on models that expose it. Lower effort trades capability for cost, so each level should be tested on an evaluation, using only the levels that the model accepts with the `thinking` setting the code sends. `max_tokens` is not the tool for shortening reasoning; it only cuts the response off.